`[Text from file sha256:<hash>:<path>]` is the first line of an entry holding text that Claude sent to a connector through a file, which happens in some organizations. In a Compliance API remote session transcript (Claude Enterprise only), the `tool_result` ends with one such entry per `sha256:<hash>:<path>` reference, which replaces a long text argument in the `tool_use` block's `input`. The entry can be missing, for example after a denied call, a user stopping Claude mid-run, edits before sending, or a session on a self-hosted runner pool. File uploads and attachments use the same kind of reference without an entry.